# Pairing session: a Python developer's first day with the Claude TypeScript SDK

**Noor:** I know the Python exceptions. How much carries over?

**Tomas:** All the per-status names. Python keeps them in the `anthropic` package, and TypeScript makes them properties of `Anthropic`: `BadRequestError` for 400, `AuthenticationError` for 401, `PermissionDeniedError` for 403, `NotFoundError` for 404, `ConflictError` for 409, `ContentTooLargeError` for 413, `UnprocessableEntityError` for 422, `RateLimitError` for 429, `GatewayTimeoutError` for 504, and `OverloadedError` for 529. `InternalServerError` matches any 5xx, so 500, 504, and 529 all fit it.

**Noor:** And a 402, which isn't in that list?

**Tomas:** Catch `APIError` and compare its `status`:

```typescript
if (err instanceof Anthropic.APIError && err.status === 402) {
  console.error("Check billing details");
}
```

**Noor:** What fires when the SDK gives up waiting?

**Tomas:** That's a client timeout, and the class is `APIConnectionTimeoutError`. The wider `APIConnectionError` takes every connection failure before a response arrives, client timeouts among them. `APIError` catches both, along with error responses and error events in a stream.

**Noor:** So `APIError` is the catch-all.

**Tomas:** Except for a connection that drops in mid-stream. With `client.messages.stream()`, that arrives as `AnthropicError`. If you pass `stream: true` instead, you catch the runtime's own error, such as `TypeError`.

**Noor:** Our job queue has its own retry logic. Does the client repeat calls too?

**Tomas:** By default it retries a failed request up to twice, for three attempts in all. What you knew as `max_retries` in Python is `maxRetries` on the TypeScript client, as in PHP. Java writes `.maxRetries()`, C# `MaxRetries`, Go `option.WithMaxRetries()`, and Rust `.max_retries()`. A value of `0` switches retries off.